The "Tool evaluation" notebook in the Claude Cookbook, published by Anthropic on September 10, 2025, shows a way to test tools built for Claude. Several agents independently work through evaluation tasks read from an evaluation file, using a supplied list of tool definitions. An evaluation task pairs a prompt with its expected answer. The code is Python, uses the `anthropic` SDK, and runs every agent on the model `claude-sonnet-4-6`:

```python
from anthropic import Anthropic

client = Anthropic()
model = "claude-sonnet-4-6"
```